The 2026 Agentic Coding Trends Report from Anthropic argues that the human role remains central even as AI capabilities expand. It describes the work as shifting from writing code to reviewing, directing and validating AI-generated code. The report quotes one of Anthropic's engineers: "I'm primarily using AI in cases where I know what the answer should be or should look like. I developed that ability by doing software engineering 'the hard way.'"